**Keeping uploaded bytes hidden until the tool call finishes**

Users of a product should not see a file that Claude uploaded until the second of the two tool calls in the upload has succeeded. A remote MCP server using the experimental `io.modelcontextprotocol/files` extension achieves this by directing uploads into a staging location. Every URL it returns gets a separate place with a random name, and that place accepts a single write and holds the upload to its declared size.